`review-proposals` is a skill in the Commercial Counsel plugin (`commercial-legal`), part of Anthropic's GitHub repository anthropics/claude-for-legal. It lets an attorney go through the pending playbook update proposals that the plugin's playbook-monitor agent has produced and approve or reject each one. Changes that the attorney approves are then applied to the team's practice profile, the file written by the plugin's cold-start interview, which asks about the team's own playbook positions and escalation rules.